**I'm brand new to the Zoom Video SDK on Windows. Once my app has joined a session, what's supposed to happen so that my own camera shows up?**

Two things happen in the `onSessionJoin()` callback, according to the Zoom plugin's `video-sdk/windows` skill. First you start your own video through the video helper, then you look up your own user object and subscribe to it:

```cpp
void onSessionJoin() override {
    IZoomVideoSDKVideoHelper* videoHelper = sdk->getVideoHelper();
    videoHelper->startVideo();

    IZoomVideoSDKUser* myself = sdk->getSessionInfo()->getMyself();
    SubscribeToUser(myself);
}
```

`SubscribeToUser` is the pattern's own private helper, which attaches a user's video canvas to a window handle. The local user comes from `sdk->getSessionInfo()->getMyself()`.